An agent on the Claude API queries the same exchange-rate service several times per task, and the service is slow. Storing repeated lookup results avoids most of those waits, a timeout caps the worst ones, and the lookup can be moved off the critical path if the task permits. When the slow piece is a custom tool and Claude has other work to do, the application can reply to the call immediately and let Claude continue while the tool runs. That arrangement is called async tools.